**Q: Our CI image pins `ant` at 1.38. If it doesn't understand the Google Cloud variables it'll just fail loudly, correct?**

Don't count on that. Releases of the `ant` CLI older than 1.39.0 ignore the settings for Claude Models on Google Cloud (Anthropic managed), and they may send your requests to the Claude API instead. A pinned 1.38 falls in that range, so exporting `ANTHROPIC_GOOGLE_CLOUD_PROJECT` and `ANTHROPIC_GOOGLE_CLOUD_WORKSPACE_ID` would have no effect on it.

Upgrade the image to the latest `ant`, meaning 1.43.0 or later. The `ant apply` command has a version requirement of its own, so check that separately if your pipeline uses it. After upgrading, run `ant auth status` and look for `Google Cloud` as the active credential.